Python code that administers Workload Identity Federation through Anthropic's Admin API can build its client without passing a credential:

```python
client = anthropic.Anthropic()

for issuer in client.organization.federation.issuers.list(limit=20):
    print(f"{issuer.id}: {issuer.name}")
```

The credential arrives in one of two ways. An automated workload configured for federation lets the SDK, or the `ant` CLI, exchange its identity token for an access token. Otherwise both tools send an `org:admin` token read from the environment. Curl-based workloads carry out the exchange on their own and store the minted token in the same variable those tools read, `ANTHROPIC_AUTH_TOKEN`.